# `enumeration.json` and `findings.json` compared

Two JSON files carry the drug data in the asset-comps skill, part of Anthropic's anthropics/life-sciences repository. Both describe a subject asset (the drug under study) and its competitors, at different depths.

| | `enumeration.json` | `findings.json` |
|---|---|---|
| Phase | 1 | 2, written and updated in the research phase |
| Purpose | All competitors found | Accumulated research findings |
| Shared top-level keys | `subject_asset`, `competitors`, `anomaly_flags` | `subject_asset`, `competitors`, `anomaly_flags` |
| Own top-level keys | `threat_summary` | `researched_on`, `landscape`, `coverage` |

In the Phase 1 file the subject asset is a summary: name, company, indication, target, mechanism, stage with region, key data, company-stated timeline and sources. The Phase 2 file gives it `efficacy` and `safety` entries in the same shape as a competitor's.

Competitor records grow in Phase 2 as well. Besides efficacy and safety, each one covers the stage with region, the detailed mechanism of action, dosing and route, `limitations`, `positioning` and `differentiation_vs_subject`. Its `timeline` says whether the drug is ahead of, level with or behind the subject asset in development. Its `commercial` field applies if the drug is marketed and holds publicly reported sales or market share.

The files summarize threat levels differently. `threat_summary` groups drug names under `level_1` through `level_4`. `coverage` counts the level 1 and level 2 competitors researched against their totals and lists `gaps`. In both files, `anomaly_flags` records what failed or could not be found, and why it matters.